A developer working with the Zoom Meeting SDK on the web may want to begin with as little as possible and add configuration afterwards. For Client View, the option that has the classic Zoom Web Client look, the Zoom plugin for Claude (`partner-built/zoom-plugin` in the anthropics/knowledge-work-plugins repository) covers this need in its Meeting SDK web skill. The page there that offers a minimal "get it to join" shape is titled Client View (Basic) Example, and it points to `../client-view/SKILL.md` for the full integration and config knobs.